**Am I right that in TRES ledger URLs the platform has to be lowercase while activity tags like SPAM are uppercase?**

Yes, the casing differs by parameter. In the `tres-ledger-link` skill of the TRES Finance plugin for Claude Code, `platforms` takes lowercased platform names such as `ethereum` or `bitcoin`, not the uppercase enum, and `filterByBookmark` takes lowercased bookmark types. By contrast, `activities` takes uppercase tag IDs such as `SPAM` or `STAKING`, or the value `no-label`. `assetClasses` takes enum IDs such as `CRYPTO`, `FIAT` or `NFT`, and `actions` takes financial action enum names such as `SEND` or `RECEIVE`. A link mixing both styles reads:

```
?platforms=ethereum&activities=SPAM&showSpam=true
```